Pasting snippets from emails or chat messages into a conversation gives Claude only the text that was copied. For work such as a project status report, Claude can instead reach the tools themselves as live data sources and search them directly. In Claude.ai, that direct access to tools like Gmail, Slack, Google Drive and Google Calendar comes from enabling connectors and integrations.